`workspace_ids` and `applies_to_all_workspaces` are two ways to enable a Claude API federation rule, the beta `BetaFederationRule` object that mints workspace-scoped OAuth access tokens for an external OIDC identity. A rule enabled through either field requires its target service account to be a member of the workspace that the token is scoped to. The service account is implicitly a member of the default workspace. Rules carrying only the legacy `workspace_id` binding do not enforce this requirement.